**Comparing the Two Tabs of the TRES Third-Party Contacts Workbook**

The `tres-export-3rd-party-contacts` skill, part of the TRES Finance plugin for Claude Code, exports unidentified counterparty addresses (external addresses that have not yet been named in TRES) to an XLSX workbook. The workbook has two tabs, and each has its own job.

| | "Contacts" | "Address details" |
|---|---|---|
| Role | Import-ready sheet | Reference sheet with enrichment data |
| Number of columns | Three | Seven |
| Columns | Contact Name, Contact Address, Contact Tag | Contact Address, Network, Inflow Txs, Outflow Txs, Inflow USD, Outflow USD, Total USD |
| Order | Total fiat volume, descending | Total USD, descending |

The "Contacts" tab matches the TRES contacts import template exactly. Only its middle column arrives filled: Contact Address carries the address identifier in its original casing, while Contact Name and Contact Tag stay blank for the user to complete.

The "Address details" tab helps the user decide which addresses to label first. The counterparties with the highest volume sit at the top, and the Network column helps narrow down which chain an address belongs to. Both tabs list the addresses in the same order.

The skill's formatting guidelines cover the whole workbook. Header rows are bold on all tabs, and column widths are auto-fitted for readability. USD columns hold numbers with no $ prefix in the cells and use Excel number formatting. One rule separates the tabs: "Contacts" is the first and active sheet when the file opens, since the user does the work there.